**I assumed Claude for M365 only logs that code ran, not the code itself. Is that right for a custom OpenTelemetry collector?**

That assumption is wrong. When Claude uses the code execution tool, the code it runs is recorded as the tool's input, and whatever the code prints is recorded as the tool's output. Each is kept up to the attribute size cap, the limit on an attribute's length. If the code fetches an address, that address can show up in the input or the output, and the fetch can also get a tool span of its own. One exception applies to collectors delivered by an administrator-managed settings document: they receive inputs only when the tool inputs category is selected, and outputs only when the tool outputs category is selected and traces are on.